Grid views are the subject of five tools that Claude can use once it is connected to a Merchkit product catalog. The tools named for creating, getting and listing grid views are `create_grid_view`, `get_grid_view` and `list_grid_views`. Ordering is named in `reorder_grid_views`, and column visibility in `set_grid_view_column_visibility`. All five belong to the Merchkit plugin listed in the Claude marketplace.